**Customer-managed encryption key: what it guards in an EFS bucket**

The optional customer-managed encryption key (CMEK) in Enterprise Frontier Safeguards (EFS, beta) on Google Cloud applies to records, which are the encrypted copies of prompts and responses. It gives the platform a way to cut off access to those records by disabling the key. Doing so has a cost: end customers' requests stop too. Safety Cases and the readable text copies of flagged prompts and responses fall outside the key and rely on the bucket's own encryption.